A regional bank's security engineer wants to review what employees ask Claude Code and Cowork, but has no appetite for operating another log pipeline. Two routes exist for a Claude Enterprise organization, and they differ in who moves and stores the data.

The Compliance API's session endpoints are pull-based: you query and export transcripts over HTTPS when you need them. Anthropic hosts the infrastructure, and your existing Compliance Access Key works. This holds both for local sessions (on users' machines) and for remote sessions (in the cloud).

OpenTelemetry logging, available for Cowork and Claude Code, is push-based. Data streams to your OTLP collector. An admin has to configure an OTLP endpoint and content-capture settings, and your team runs the collector and the storage.

With no servers to spare, this engineer fits the Compliance API, which Anthropic also recommends for retrieving session content.